# How to browse the ACME retail storefront and read its product visuals

The retail example in Anthropic's anthropics/commerce-agents repository has a storefront web app over a catalog of fictional ACME products. These steps start it and explain what appears beside each product.

**1. Start the demo.** This command runs the API on port 8000 and the storefront on port 3000:

```bash
python scripts/run_demo.py retail
```

Browsing the catalog does not need `ANTHROPIC_API_KEY`. Chat does need it, either in the repo-root `.env` or in the environment.

**2. Expect two kinds of visual.** Some products have an image file in `examples/retail/storefront-web/public/products/`, such as `AR-1501.webp` for the ACME Paws Orthopedic Memory Foam Dog Bed, Large. A product with no file in that directory gets one of the storefront's built-in emoji tiles instead. That fallback is intentional, so an emoji tile is designed behavior and not a fault.

**3. Treat pictures as category illustrations.** The ACME products are fictional, and the images do not depict them. A picture only conveys the type of item. Both puzzles, the ACME Playroom National Parks 1000-Piece Puzzle (`AR-1407.webp`) and the ACME Makers 300-Piece Meadow Puzzle (`AR-2104.webp`), use rawpixel images that represent the category.

**4. Know what was kept out.** Curation excluded real brands, logos and identifiable people from the image set.

**5. Look up an image's origin.** `IMAGE-CREDITS.md`, in the same directory, has a table whose columns are File, Fictional product, Source, Creator and License.